**Q: Importing chartkit for the claude-tag-data-viz graphing skill needs an absolute path, right?**

Yes. The graphing skill in Anthropic's claude-tag-data-viz plugin has Claude add the skill's `scripts/` directory to `sys.path` and then import `chartkit`, the skill's kit of chart primitives. It asks for the absolute path, not a relative one, because the working directory is the user's project. The skill's examples use a placeholder, `/path/to/graphing/scripts`, which must be replaced with the real location:

```python
import sys
sys.path.insert(0, "/path/to/graphing/scripts")
import chartkit as ck
```

After that, the primitives are called through the `ck` alias, as in `ck.theme()`.